"Native addon load failures" is a category in the Zoom plugin's "Common Issues" guide for the Zoom Meeting SDK on Electron, part of the anthropics/knowledge-work-plugins repository. Its first recommendation is to check ABI (application binary interface) compatibility between Electron and Node. The guide then advises rebuilding native modules for the Electron version in use and confirming that the platform binaries are present in the package/runtime paths.